Simone keeps her lender's partner records up to date in nCino Mortgage. She has heard that colleagues now manage loan officers by chatting with Claude, and she asks whether partners are covered too or whether she is left out.

They are covered. The tool list of nCino Mortgage Admin MCP, a plugin in the Claude marketplace, includes four tools for partners:

```
ncino_mortgage_create_partner
ncino_mortgage_get_partner
ncino_mortgage_disable_partner
ncino_mortgage_enable_partner
```

Each name states its action. One creates a partner and one gets an existing partner, while the last two disable and enable a partner. If Simone needs to add a new partner, `ncino_mortgage_create_partner` is the match, and `ncino_mortgage_disable_partner` fits when one should be switched off. The plugin's listing says that every action runs against the user's existing permissions.